**We're decommissioning a service account next week. It created a few scheduled Managed Agents deployments on Claude Models on Google Cloud (Anthropic managed), and I figured they'd die off by themselves once its access is gone. Anything else to do?**

Yes: pause or archive each deployment yourself. The platform checks access once, when a deployment is created. It doesn't re-check the creator's access on each scheduled run, so those deployments keep running after you revoke the service account's role.

Sessions follow the same rule. If one is running when you decommission the account, revoking access doesn't stop it either. Send it a `user.interrupt` event by itself, and archive or delete it once it's `idle`.